Saving a Claude response as JSON, or passing it to code that expects an ordinary dictionary, takes a conversion, since the Anthropic Python SDK hands back a `Message`, which is a Pydantic model. The SDK supplies one method for each target format. JSON comes from `to_json()`, while a plain dict comes from `to_dict()`.

```python
import anthropic

client = anthropic.Anthropic()
result = client.messages.create(
    model="claude-opus-5-6",
    max_tokens=1024,
    messages=[{"role": "user", "content": "Write a haiku about rain."}],
)
serialized = result.to_json()
as_dict = result.to_dict()
```